**How an MCP App blends into a Claude conversation**

An MCP App is a widget that Claude renders inside a sandboxed iframe. Several frames can sit between the widget and the chat surface, and Claude has already made each of them transparent. The conversation therefore shows through the widget unless the app's own document paints over it.

That arrangement lets an app look native. When the widget keeps its background transparent and draws its text and borders with the host's style variables, it reads as part of the conversation instead of an embedded box. It also tracks the user's choice of light or dark mode automatically.

Theming assumes an app that already renders in Claude, with a registered UI resource and an `App` instance from `@modelcontextprotocol/ext-apps`. Two steps follow:

1. Let the host background show through: leave the body background unpainted, declare `color-scheme`, and request a borderless frame.
2. Apply the host style variables at runtime.

The second step draws on `hostContext`, an object that Claude hands to the widget during the `connect()` handshake. Three of its fields concern theming:

| Field | What it holds |
| :- | :- |
| `theme` | `"light"` or `"dark"` |
| `styles.variables` | CSS custom properties |
| `styles.css.fonts` | `@font-face` rules for Anthropic Sans, served from `https://assets.claude.ai` |

The custom properties in `styles.variables` fall into seven families. Four cover color: `--color-background-*`, `--color-text-*`, `--color-border-*` and `--color-ring-*`. One covers type, `--font-*`. The remaining two describe border shape: `--border-radius-*` and `--border-width-*`.